A technical writer at a tooling company is drafting an internal guide on how Model Context Protocol (MCP) features get retired. She found a proposal that describes the process and wonders whether she can quote it as today's rulebook.

The document is SEP-2596, "Specification Feature Lifecycle and Deprecation Policy", a Process-type MCP proposal. Den Delimarsky (@localden) created it on 2026-04-17 and is both its author and its sponsor; its pull request is #2596. Its status is Final, and it is preserved as a historical record of the design as accepted. Protocol changes made after finalization are not reflected in it.

She can cite SEP-2596 to explain the accepted design and its motivation. For authoritative requirements, her guide should send readers to the current MCP specification and its changelog.